**One of our developers logged in to Claude Code with her personal account on a work laptop. The company has ZDR, so is she covered?**

Those sessions are not covered. Zero Data Retention (ZDR) for Claude Code on Claude for Enterprise follows authentication: it applies to requests that authenticate into an organization with ZDR enabled. A personal account doesn't do that, and neither does an API key that belongs to a different organization, so both kinds of session fall outside ZDR. To get coverage, she needs to sign in to your ZDR-enabled organization. Administrators can require that claude.ai logins belong to that organization by deploying the `forceLoginMethod` and `forceLoginOrgUUID` managed settings.